The `capacity-plan` skill in the Operations plugin, part of Anthropic's knowledge-work-plugins repository, names four situations in which it should be used. They are heading into quarterly planning, a team that feels overallocated when the numbers are needed, a decision about whether to hire or deprioritize, and stress-testing whether upcoming projects fit the people already on hand.